**Q: "Claude in Amazon Bedrock" and "Claude on Amazon Bedrock" are the same thing with a typo, right?**

They are two separate ways of reaching Claude through Amazon Bedrock, and they serve different APIs.

- **Claude in Amazon Bedrock** (`bedrock-mantle`) is the one for the Messages API, served at `/anthropic/v1/messages`.
- **Claude on Amazon Bedrock** (`bedrock-runtime`) is the one for the `InvokeModel` and `Converse` APIs, and for SDK clients such as `AnthropicBedrock`.

Check what your code calls to see which applies. An application built on `Converse`, `InvokeModel` or the `AnthropicBedrock` client belongs with `bedrock-runtime`. One that posts to `/anthropic/v1/messages` belongs with `bedrock-mantle`. In both cases you authenticate with the cloud platform's own credentials.